A user's reply, or any other event that continues earlier work, resumes an always-on agent's existing session (its transcript of messages and tool calls), while all other events open a new one. Either way the event travels the same path. A handler records it and wakes a background worker; the worker collects what is pending, hands it to the agent loop, waits until the run of work ends, and then marks those events as done. Anthropic's "Building always-on agents" presents this sequence as the flow of the event inbox.